Self-hosting a sandbox does not require giving up a managed agent loop on Claude Platform. A team can use a self-hosted sandbox, or choose a Linux container that Anthropic hosts, while Anthropic runs the tool loop. Both choices are offered by Claude Managed Agents. A team on the Messages API supplies its own sandbox and also writes the tool loop itself.